When a Claude API request is refused, another model may be able to take it over. Planning for that handoff means knowing which models qualify and what to change in the request once the other model steps in. Claude Platform calls the qualifying models fallback models, and its refusals and fallback reference has a topic of that name covering both points.